**`max_content_tokens` (Claude Managed Agents)**

`max_content_tokens` caps how much fetched page content is included in the context. In Claude Managed Agents (beta header `managed-agents-2026-04-01`) it applies only to the `web_fetch` entry in the agent toolset's `configs`, and its value must be a positive integer. The field is `maxContentTokens` in Java and PHP and `MaxContentTokens` in C# and Go. A Python toolset with the cap set:

```python
{
    "type": "agent_toolset_20260401",
    "configs": [
        {"name": "web_fetch", "max_content_tokens": 50_000},
    ],
}
```